The outcome and time of an Amazon S3 bucket's latest check get recorded at specific moments in the Enterprise Frontier Safeguards beta: at activation, upon passing Anthropic's check before the bucket is attached as `safeguards_storage`, and, on Claude Platform, whenever the daily check reaches a result. A daily check with no result records nothing, so the values can be stale. The Admin API exposes them for customer-owned buckets whose `status.type` is `available`, `active`, or `draining`, in the `status` fields `healthy` (passed or not) and `last_checked_at` (when).